A suspect quantity by itself does not reveal whether its author assumed a cause that affected a whole run or one that affected a single part. The difference matters to whoever uses the write-up next, since those two assumptions lead toward completely different root causes. For that reason the `ncr-writeup` skill in Anthropic's Claude for Manufacturing plugin always shows the reasoning behind the number, in a required field named `scope_reasoning`.